**Q: My Claude Code `PreToolUse` script needs to see the shell command Claude is about to run. Where does it get that?**

Read it from stdin. When the `PreToolUse` event fires ahead of a tool call, Claude Code passes the tool input to a command hook as JSON on standard input. For a Bash call that removes a build folder, the payload looks like this, with other fields elided:

```json
{ "tool_name": "Bash", "tool_input": { "command": "rm -rf /tmp/build" }, ... }
```

The tool's name is in `tool_name`, and the shell command is nested at `tool_input.command`. A Bash script on macOS or Linux can extract it with `jq`, which has to be installed and on your `PATH`:

```bash
COMMAND=$(jq -er '.tool_input.command // ""')
```